To receive `a/b` and `x^2` in ordinary characters, the request has to override the LaTeX default of Claude's latest models. This Python SDK call to Claude Opus 5.6 does it by passing the plain-text math instruction as the system prompt:

```python
client = anthropic.Anthropic()

message = client.messages.create(
    model="claude-opus-5-6",
    max_tokens=1024,
    system=r"""Format your response in plain text only. Do not use LaTeX, MathJax, or any markup
notation such as \( \), $, or \frac{}{}. Write all math expressions using standard text
characters (e.g., "/" for division, "*" for multiplication, and "^" for exponents).""",
    messages=[{"role": "user", "content": "Explain the quadratic formula."}],
)

print(message.content)
```

The instruction rules out MathJax and other markup along with LaTeX, and it names the replacement symbols for division, multiplication and exponents.